**Checks that stay in your process when the browser is elsewhere**

Moving the browser away from your SDK code does not move the URL policy, request interception, or the `confirm` approval callback. These continue to execute in your process, whether the browser comes from a hosted service, sits behind a DevTools URL, or lives in a separate container. What those setups have in common is that the browser and the SDK process have no shared filesystem. The browser toolset (beta) in Claude's Python and TypeScript SDKs handles any such browser under the name remote browser.